After turning on `CLAUDE_CODE_ENABLE_GATEWAY_MODEL_DISCOVERY=1`, you may want proof that Claude Code fetched the model list from your LLM gateway, the proxy to the model provider, or a record of a `404`, timeout, or redirect. Launch with `claude --debug` and open the log at `~/.claude/debug/<session-id>.txt`. A count of cached models is written on the first successful discovery, and it reappears only after the gateway's list has changed. The entries to search for are tagged `[gatewayDiscovery]`.